`/ip-legal:invention-intake` is a command in the ip-legal plugin of Anthropic's Claude for Legal that gives an invention disclosure a first-pass screen. The screen looks at four things: novelty, obviousness, §101 and bar dates. Its sibling command, `/ip-legal:infringement-triage`, triages infringement across all four intellectual property (IP) rights. What either command produces is a draft for attorney review and does not count as legal advice or a legal conclusion.